A market researcher with long interview transcripts may want the key points quickly, answers to specific questions about the data, and precise references back to the transcripts and video recordings. Anthropic's case study describes three Claude-powered functions for these needs: transcript summarization, qualitative data querying and contextual citations. All three are part of Quillit, the qualitative research product developed by Civicom.